# Design note: supporting Client ID Metadata Documents in an authorization server for MCP

**Context.** A Client ID Metadata Document is a JSON file, hosted by a client, whose HTTPS URL acts as that client's `client_id`. Under version 2026-07-28 of the Model Context Protocol (MCP) authorization specification, both MCP clients and authorization servers SHOULD support these documents for client registration. Support carries an obligation: an implementation that offers it MUST follow the IETF draft "OAuth Client ID Metadata Document" (draft-ietf-oauth-client-id-metadata-document-00).

**Discovery.** MCP clients read our OAuth Authorization Server Metadata to learn how they can register, so we advertise the capability there:

```json
{
  "client_id_metadata_document_supported": true
}
```

A different property in that metadata, `registration_endpoint`, is the indicator for Dynamic Client Registration, which is deprecated as of protocol version 2026-07-28.

**Mandatory validation (MUST).**

- The `client_id` in the fetched document equals the URL exactly.
- Redirect URIs presented in an authorization request are validated against those that the document lists.
- The document is valid JSON and contains the required fields, which are at minimum `client_id`, `client_name` and `redirect_uris`.

**Recommended behavior (SHOULD).**

- Fetch the metadata document when a `client_id` arrives in URL format.
- Cache the metadata, honoring HTTP cache headers.
- Follow the security considerations in Section 6 of the draft, along with MCP's Client ID Metadata Document Security guidance.

**Decision.** The server implements all three validations and adopts all three recommendations. Caching lets later authorization requests from the same client reuse metadata that was already fetched, and the HTTP cache headers on the client's document govern that reuse.